**The advisor tool's `model` field also changes the payload**

The `model` field in the Claude API's advisor tool definition (beta) selects the advisor, and with it the shape of the result. Moving it from `claude-opus-4-8` (Claude Opus 4.8, plaintext) to `claude-opus-5-6` (Claude Opus 5.6, encrypting) puts the advice under `encrypted_content`, which can be replayed but not read. Python code that takes `.text` unconditionally then gets nothing back:

```python
# block is an advisor_tool_result block
advice = block.content.text  # works with Opus 4.8, nothing with Opus 5.6

# safe with either advisor
if block.content.type == "advisor_result":
    advice = block.content.text
```